**Q: The same app runs Claude Sonnet 5.6 on the Claude API and on Vertex AI. One side logs `schema_compilation_rate_limit_exceeded` with a 429. Will the other report it identically?**

No, the status code differs. With Claude Opus 5.6 and Claude Sonnet 5.6, each organization has a share of time for compiling JSON output schemas, the schemas you send to define the shape of the model's JSON output. When that share is used up, the Claude API returns HTTP 429 with the error code `schema_compilation_rate_limit_exceeded`. On Amazon Bedrock and Vertex AI, the same condition is a 529.

So a 529 from either model on Vertex AI or Bedrock may point to schema compilation time and not to general overload. Retry later, or send fewer different schemas. On those two platforms the error is more likely even with one schema, so send more slowly.